**I wrote `error.error_code() == ErrorCode::EnforcedSpendLimitReached` against the `anthropic` crate and the types don't line up. What am I missing?**

Two small pieces: a `Some` and an `&`. In the Claude API Rust SDK (currently beta), an API error's `error_code()` is compared against an optional reference, so a bare enum value on the right-hand side is the wrong shape. Wrap a reference to the code in `Some`. The enum lives at `anthropic::error::ErrorCode`, and the error comes from the `CallError::Api` variant. The check for an enforced spend limit then reads like this:

```rust
use anthropic::CallError;

if let Err(CallError::Api(error)) = client.messages().create(params).await {
    if error.error_code() == Some(&anthropic::error::ErrorCode::EnforcedSpendLimitReached) {
        eprintln!("Enforced spend limit reached: {error}");
    }
}
```

The broader `kind()` check needs no wrapper: `error.kind() == ApiErrorKind::RateLimit` compares directly.